**My plan is to try our own encryption key on a workspace and roll back if we don't like it. And if someone deletes the key, Anthropic can restore our data, can't they?**

Neither assumption holds on Claude Platform. Attaching a customer-managed encryption key (CMEK) to a workspace can't be undone, so a rollback isn't available. If the key is deleted, Anthropic can't recover the data it protects.

In the Admin API sequence of create, validate, and attach, this permanence applies to the attach step, the workspace update that sets `external_key_id`. Make sure validation returned `status` `success` and that you have the right workspace before that call, and guard the key against deletion afterward.